ROAM is a risk management framework that the stakeholder-update skill in Anthropic's product-management plugin sets out in four categories. Resolved means the risk is no longer a concern, and how it was resolved gets documented. Owned means the risk is acknowledged and someone is actively managing it, so the owner and mitigation plan are stated. Accepted means the risk is known but the team proceeds without mitigation, documenting the rationale. Mitigated means actions have reduced the risk to an acceptable level, with a record of what was done.